**How many memory stores come back per page**

Twenty stores is the most that a page contains when a Claude API client calls List Memory Stores (`GET /v1/memory_stores`, in beta) without choosing a page size. A client can lower that ceiling as far as 1 or raise it as far as 100; the value has to stay within that range. The page size is chosen with the `limit` query parameter, so `limit=100` requests the largest pages that the endpoint allows.